**Worked example: an equipment tracker built with the Softr connector for Claude**

Suppose an office manager wants an internal app that tracks laptops and monitors, and has connected Claude to a workspace in Softr, an AI app builder.

*Data comes first.* The Softr connector lets Claude create tables and fields to match a project, structure and import records, and browse data sources already connected by the user. The manager asks for an equipment table with fields for item name and location. The connector's database and record tools include `create_database`, `create_table`, `create_field`, `create_record` and `create_records` for adding things, `aggregate_data` for aggregation, and `delete_database`, `delete_table`, `delete_field`, `delete_record` and `delete_records` for removing them.

*The app sits on top.* Once the records are in place, the manager asks Claude to generate an app over that data. Claude can add pages and blocks and put them in order, configure sign-up and login, define user groups and page permissions, and manage app users. The manager requests one group for staff and one for administrators.

*Preview, then publish.* Claude can preview the result. Publishing live happens when the user asks for it, so the manager looks over the preview and then tells Claude to publish.

*Editing continues outside the chat.* According to Softr's listing in the Claude marketplace, everything Claude makes shows up in Softr Studio exactly like work done by hand. A week later a colleague can rearrange a page in the visual builder, because nothing is locked into the conversation.